**Q: Does the Claude API endpoint for listing my org's connectors have any error codes of its own, or just the generic ones?**

It has one. List Connectors (`GET /v1/organizations/connectors`) defines the error code `too_many_connectors`, which comes back with HTTP status 400. A Connector here is a remote MCP server that the organization has added for its members. The code appears in the response body at `error.details.error_code`, and retrying the same request will not clear it. The endpoint can also return the Claude API's general HTTP errors.

The Connectors API is in beta and needs the header `anthropic-beta: ce-connectors-2026-09-16`. It is available to Claude Enterprise organizations only, not to Claude Platform (Claude Console) organizations or to organizations with HIPAA readiness enabled.